**Check your eval before trading reasoning for speed**

Roughly one answer in four was lost when a claims desk agent on Haiku 5.5 stopped reasoning in order to respond faster, according to the Claude Cookbook's latency guide of November 2, 2026. Results on another agent may differ, so the deciding evidence is an eval of your own tasks: if accuracy holds there, keep the faster configuration, and otherwise leave thinking on. The Claude API setting in question is `thinking: {"type": "disabled"}`, usable at `high` effort or lower.